**`scripts/thumbnail.py` in the `pptx` skill**

`scripts/thumbnail.py` belongs to the `pptx` skill in Anthropic's anthropics/skills repository and makes a labeled grid of every slide in a deck, intended for picking template layouts. It works on `.pptx` files only. The second argument, `prefix`, is optional, but the skill says to pass it: the default is `thumbnails`, and that default overwrites the grids of any other deck processed in the same directory.

```
scripts/thumbnail.py deck.pptx [prefix]
```